**Where and when to write a customer's access token for a sandboxed agent**

Two moments call for writing a Linked billing customer's access token into an agent's sandbox: once ahead of the agent's start, and immediately after every token refresh. In the Claude Platform OAuth beta, the record has the type `oauth_token`, the token itself, and an expiry given in Unix seconds:

```json
{"type": "oauth_token", "access_token": "sk-ant-oat01-...", "expires_at": 1793635200}
```

Within the configuration directory that also contains the profile's `configs` folder, so that the two folders are side by side, this record is saved as `credentials/customer.json`.